**Why an update to default Claude Code managed settings returns 404**

A `404` from `POST /v1/organizations/claude_code/managed_settings/rbac_group_default` has two documented causes specific to this endpoint's beta status. One is that the calling organization has not been enabled for the Claude Code Managed Settings API beta, which is open to Claude Enterprise organizations only. The other is that the request lacks the required beta header. The header goes on every call, and in curl it is written like this:

```bash
-H 'anthropic-beta: ce-claude-code-managed-settings-2026-10-06'
```